You may have a Claude Code setup you want to hand to others, reuse across many projects, or release in versions. Or you may want to adopt another person's setup through a single command and receive updates from the marketplace (plugin catalog) it came from. Both cases involve bundling multiple skills, subagents, hooks, or MCP servers together instead of configuring them separately, and both call for a plugin.